Nobody in a Claude Enterprise organization holds two organization roles at once, so one value from the Admin API describes each person's position. A standard member reads as `user`. Someone able to manage the organization's members reads as `membership_admin`. A person whose permissions flow from the custom roles on their groups is `managed`, and an organization owner is `owner`. The last value, `primary_owner`, appears on a single member only.